**Q: I'm a student in the clinic and my professor is swamped. I can just run `/legal-clinic:build-guide` and draft the practice-area guide for her, right?**

A: No. That skill, part of the legal-clinic plugin in Anthropic's claude-for-legal repository, is for supervising attorneys only. Its first step is to read the Role under `## Who's using this` in `~/.claude/plugins/config/claude-for-legal/legal-clinic/CLAUDE.md`, and it stops if the role is not "Supervising attorney." Its message tells students to run `/legal-clinic:ramp` to onboard, or to ask their supervisor to author a guide for the clinic. Actual supervisors who get stopped are told to set their practice profile role through `/legal-clinic:cold-start-interview`.